**A scanned claude.ai save that never went live**

An administrator saves a Claude Enterprise plugin version in claude.ai, it is held for content scanning, and the scan passes, but members never receive it. One cause is a Plugins API upload that became the served version in the meantime. After that, the held version no longer goes live on its own and needs an explicit choice, such as setting `served_version_id` to it with `POST /v1/organizations/plugins/{plugin_id}`. What the upload canceled is known as the version's wait.